Did the runs pause, or are they still working? A client watching a Claude Managed Agents (beta) session may be unable to answer that from events alone. A dashboard that labels dynamic workflow runs "paused" could be wrong, and so could one that labels them "running", because both outcomes can occur and the runs' events might not distinguish them. Client logic has to allow for either. This ambiguity follows a `user.interrupt` sent while workflow runs are open.